# Support reply: "Can I look up whether my fallback credit token is still good?"

**Question.** Our app uses message threads on the Claude API. After `claude-opus-5-5` refused a request, we saved the fallback credit token. We want to query its status before retrying on another model, and cancel it if the user leaves.

**Answer.** Neither operation exists. Fallback credit, the beta that lets a retry avoid paying to cache the conversation twice, has no endpoint that reads a token or revokes one. Token counting isn't a workaround, because it rejects the `fallback_credit_token` field. For requests outside message threads there is nothing to look up at all: the token is stateless and the API keeps no record of it.

Your own code can track the age. A token lives for 5 minutes, counted from the refusal. A later retry gets a 400 error or the reason `expired`, and no change to the request brings the credit back. An ordinary token can be redeemed as often as you like inside that window, but yours came from a message thread, so it has exactly 1 use.

Plan that one attempt carefully:

- Send it on a request that creates a thread, or on one that uses no thread. A continue request can't redeem it.
- Include the entire conversation, along with the `system` and `tools` in effect.
- Treat a timeout as possibly final. A failure of that kind can use up the token without any notice.

If the token has been spent, the next attempt returns a 400 error or `expired`, even though less than 5 minutes have passed. For a user who leaves, simply discard the token.